The review-reputation skill in Anthropic's Small Business plugin treats a removal request, meaning asking the review platform to take a review down, as an escalation with a narrow trigger. It says removal is worth requesting only when a review clearly breaks the platform's rules. The cases it lists are a review of the wrong business, a review with no actual transaction behind it, personal attacks, and an obvious conflict of interest.